**Q: Before I sit down for the law-student setup interview in claude-for-legal, can you tell me how it's organized? I like knowing what's coming.**

A: The cold-start-interview skill of the law-student plugin walks through five parts, numbered from zero.

- **Part 0** asks who is using the plugin and what is connected: student, grad or other, and whether document storage is available.
- **Part 1** covers where you are.
- **Part 2** covers how you learn, as a choice between drill-me and explain-to-me.
- **Part 3** is labeled strong/shaky/avoid.
- **Part 4** is the materials intake, with a target of 10 to 20 items.

Once these parts are finished, the skill has Claude re-read your answers, write your profile and ask you to confirm it.